Priya maintains a Model Context Protocol (MCP) server that files tickets in an outside help-desk service. She currently asks users to paste their API key into a form that the client displays, and she wants the key to skip the client entirely.

URL mode elicitation fits. Elicitation is how an MCP server requests input from a user, and URL mode sends the user to a web page in the browser. SEP-1036, the Standards Track proposal created 2025-07-22, says that the request MUST specify `mode: "url"` and carry three string parameters:

| Parameter | Purpose |
| - | - |
| `url` | Where the user should navigate |
| `elicitationId` | A unique identifier for the elicitation |
| `message` | A human-readable explanation of why the interaction is needed |

SEP-1036 has Final status and is preserved as a historical record of the accepted design, so Priya should confirm the requirements against the current MCP specification.